**Q: Since /balance-sheet in the Arfiti plugin runs a Python formatting script, I figure /cash-flow has its own one that reshapes the numbers too. Right?**

No. The Arfiti plugin's `/cash-flow` command uses no formatter. Its listing in the Claude marketplace says the server's rows and totals are shown as returned by Arfiti. The command presents the server's cash flow statement along with an opening-to-closing cash bridge, which links the starting cash balance to the ending one, and the reconciliation verdict. Other report commands in the plugin do use scripts: `/balance-sheet` uses `format_balance_sheet.py`, and the aging reports use `format_aging.py`.